**Terminal session: from a finished `setup` run to a running MCP tunnel**

This session follows the programmatic-access install of MCP tunnels on Claude Platform (research preview) with Docker Compose. The setup component, which authenticates through Workload Identity Federation, has just exited, and the shell is in `mcp-tunnel/`.

The domain comes first, since the next command substitutes it into a file:

```bash
export TUNNEL_DOMAIN=$(sudo cat data/tunnel-domain)
echo "$TUNNEL_DOMAIN"
```

Now the proxy config gets written:

```bash
cat > config/mcp-proxy.yaml <<EOF
listen_addr: ":8080"
log_level: info
shutdown_timeout: 30s
tunnel_domain: ${TUNNEL_DOMAIN}
tls:
  cert_file: /data/tls.crt
  key_file: /data/tls.key
routes:
  echo: http://hello-mcp:9000
EOF
```

The `tunnel_domain` value is mandatory. The proxy cuts that suffix off each incoming hostname and searches `routes` for the subdomain that remains. Entries in `routes` are written as subdomain-to-URL pairs in a flat map, never as list items.

The single entry here sends `echo` to the sample MCP server. That server exists only if a `hello-mcp` service was appended to `docker-compose.yaml`, using `python:3.13-slim` and the command `pip install --quiet mcp && python hello_server.py`. With your own MCP servers, swap the entry out or add others beside it.

Two commands remain, one to load the tunnel token and one to start the containers:

```bash
export TUNNEL_TOKEN=$(sudo cat data/tunnel-token)
docker compose up -d
```

The session ends without a revocation step. Workload Identity Federation tokens last 1 hour by default and then expire without any action from you.